**Token creation in the sample `AuthSystem`**

`AuthSystem`, the sample class in Anthropic's guide "Scaling agentic coding across your organization", issues JWTs (JSON Web Tokens) signed with the HS256 algorithm. Every payload carries four fields: `user_id`, `type`, `exp` and `iat`. Tokens of type `access` expire after 1 hour by default, tokens of type `refresh` after 30 days by default, and tokens of type `reset` after 1 hour.

```python
payload = {
    'user_id': user_id,
    'type': 'access',
    'exp': datetime.utcnow() + timedelta(hours=self.access_token_expire_hours),
    'iat': datetime.utcnow()
}
return jwt.encode(payload, self.secret_key, algorithm='HS256')
```